**Q: Reviews are our bottleneck. Which automated code reviewers use Claude, and what results do they claim?**

The Powered by Claude directory on claude.com includes CodeRabbit, Ellipsis and Greptile. CodeRabbit delivers context-aware, automated reviews and claims to cut review time and bugs in half. Ellipsis reviews code, fixes bugs, tracks engineering productivity and automates workflows. It claims installation in over 67,000 repositories and an average 20% increase in engineering velocity. Greptile is a code review and repository analysis tool that helps developers understand large codebases through intelligent code search and analysis, and its listing gives no performance figure. The numbers for CodeRabbit and Ellipsis are the claims made in their own listings.